Adding a module that only reads Anthropic data sources can be enough to break `terraform init`. The requirement is per module: each one that uses resources or data sources from the Anthropic Terraform provider has to state the provider's source itself, or Terraform looks for `hashicorp/anthropic` and initialization fails. Open that module's `required_providers` block and set:

```hcl
source = "anthropics/anthropic"
```